A newly promoted team lead is responsible for more services, alerts and threads than she can hold in her head. She asks how other managers split the load with an AI without giving up responsibility for results.

Alex Dejeu, engineering manager at the fintech startup Kikoff, described a division of labor in "The Claude Tag guide for startups", published by Anthropic on November 13, 2026. Kikoff uses Claude Tag, which adds @Claude to Slack channels, as first responder in its triage channels. Dejeu said: "I'm always hyped when Claude catches an issue before a monitor or human does. One person can only personally manage so much context, Claude Tag helps us organize and own some context, and we manage the outcomes."

In Dejeu's account, the limit is how much one person can track. Claude Tag helps organize and own some of that context, and the Kikoff team manages the outcomes.